**Worked example: captioning a product catalog with Claude Opus 4.6**

An online shop has photos of its stock and needs a written description for each item. Claude Opus 4.6 (`claude-opus-4-6` on the Claude API) suits the shape of the job, since it accepts images together with text and produces text. The shop estimates 40 million input tokens and 8 million output tokens in total.

At base prices of $5 / MTok input and $25 / MTok output (MTok is one million tokens):

- Input: 40 × $5 = $200
- Output: 8 × $25 = $200
- Total: $400

The Batch API takes 50% off input and 50% off output, so the same volume costs $100 + $100 = $200.

Response length is no obstacle for short captions. The synchronous Messages API caps Claude Opus 4.6 at 128K output tokens. The Message Batches API can go to 300K, a beta limit that needs the `output-300k-2026-03-24` beta header, and this job has no use for it.

To see where Claude Opus 4.6 sits on price, apply the same token counts to the base rates of the current lineup:

| Model | Input / output per MTok | Total |
| :-- | :-- | :-- |
| Claude Fable 5.2 | $8 / $40 | $640 |
| Claude Opus 4.6 | $5 / $25 | $400 |
| Claude Opus 5.6 | $4 / $20 | $320 |
| Claude Sonnet 5.6 | $2 / $10 | $160 |
| Claude Haiku 5.5 | from $0.10 / $0.50 | from $8 |

Only Claude Fable 5.2 costs more per token. All five share a 1M-token context window and 128K max output. The table holds token counts fixed, which is a simplification.